The board-minutes skill of Anthropic's corporate-legal plugin tells Claude how to establish the quorum requirement, the attendance needed for a valid meeting. Claude checks the charter and bylaws first. If the charter is silent, it researches the applicable state corporate law to find the default rule for that entity type. Whatever it confirms is recorded in the drafting notes, with source and pinpoint, a pinpoint being the exact place in the cited authority.